Dana runs the office at a landscaping company that keeps its staff records and payroll in Paycor. She already uses Claude for writing and wonders whether it can also reach the company's HR system.

The Paycor WISE Assistant plugin is built for that link. It is listed in the Claude marketplace, and it connects Claude to Paycor's workforce intelligence experience. WISE Assistant is Paycor's AI-powered assistant, and the listing names three things that it helps users do: complete Paycor workflow tasks, find workforce insights, and answer HR and payroll questions.

To set it up, Dana would open the Paycor WISE Assistant listing in the Claude marketplace and choose "Add to Claude", which opens in a new tab. The plugin brings the intelligence of WISE Assistant into Claude, where she can put her questions in natural language.